**`BetaAccessTransparency`**

`BetaAccessTransparency` is an object type in the Claude API's beta Compliance Settings. It reports whether Access Transparency is on. The object has a `type` field that takes one of two string values, `"disabled"` or `"enabled"`. The API reference marks the object as read-only. With Access Transparency on, the object looks like this:

```json
{"type": "enabled"}
```